A join that fails with a password error despite a correct password may come down to one letter. The Zoom Meeting SDK for Web has two views, and they spell the parameter differently, as noted in the troubleshooting guide of the partner-built Zoom plugin in anthropics/knowledge-work-plugins. In Component View the call is `client.join({ password: 'meeting123' })`, all lowercase. Client View capitalizes the W, so its call is `ZoomMtg.join({ passWord: 'meeting123' })`.